**`external_key_id` and `anthropic-version` on Update External Key**

`external_key_id` is the path parameter of the Claude API's Update External Key endpoint. It is a string holding the ID of the External Key to update, with a maximum length of 2048. An example of such an ID is `ekey_01SDCCSbTxrXDpWc1phhtcfK`. The endpoint also accepts the `anthropic-version` header, an optional string; the example requests send `2026-10-21`.

```
POST /v1/organizations/external_keys/{external_key_id}
anthropic-version: 2026-10-21
```